Going from an idea to a live campaign in a single conversation, then understanding its return, is what a partner statement claims for TikTok business tools inside Claude for Small Business. A second partner statement covers store operations: viewing live sales and inventory, having a reorder drafted before a bestseller runs out, and turning the product catalog into next week's campaign. That one concerns the Shopify integration. Both claims come from partners quoted in Anthropic's announcement of new Claude for Small Business workflows and integrations.